How long should Claude deliberate over a structural-load question? A developer of a home-renovation calculator used to answer that with a fixed token allowance, and the request now fails with a 400 on Claude Opus 4.8.

That allowance is `budget_tokens`, and the Claude API rejects it on Claude Opus 5.6, Claude Sonnet 5.6, Claude Opus 5.5, Claude Opus 5, Claude Fable 5, 5.1 and 5.2, Claude Opus 4.8 and Claude Opus 4.7. On these models the replacement is adaptive thinking, sent without the budget:

```json
{"thinking": {"type": "adaptive"}}
```

If part of the calculator still runs on an older model that accepts `budget_tokens`, a separate rule applies there. The budget must be smaller than `max_tokens`, and a budget equal to or larger than `max_tokens` also returns a 400.